**Q: If I'm reading the On-Call Kit correctly, when Claude keeps misdiagnosing the same kind of alert, I'm meant to edit the playbook file instead of correcting it in Slack each time. Correct?**

A: Correct. One rule runs through all of Anthropic's On-Call Kit (anthropics/oncall-kit): "when a diagnosis is wrong, fix the playbook that produced it, not just the answer." The kit separates two cases. A one-off miss gets corrected in the incident thread. A repeated miss means that a playbook file needs amending, where playbooks are the files drafted during setup from the team's past incidents. The README credits the idea to the migration kit, which lives in the GitHub repository anthropics/code-migration-kit-with-claude-code.